Python, C# and Go developers who want to block an unapproved tool call on the Claude SDK's beta tool runner must place the check in the tool function itself. Supplying your own `tool_result` from the loop doesn't prevent execution in Python or C#, and Go's `AppendMessages` doesn't take control of the turn. That loop-level denial technique, known as a take-over, can't serve as the approval gate in those languages.